By the time a corporate launcher for Claude Code runs `exec "$@"`, its argument list should hold only the Claude Code command, exactly as it arrived. That takes one cleanup step when the launcher has options of its own, because those options sit at the front of the list, ahead of the command. A `shift` removes them. The options come from whatever follows the launcher's path in the `CLAUDE_CODE_PROCESS_WRAPPER` value, such as `--profile cc` in `/opt/corp/launcher --profile cc`. Claude Code reads that variable from v2.1.208 onward and ignores it on Windows.